**Q: My MCP client got a result with no `resultType`. I assumed that's a malformed response and I should reject it. Correct?**

Not when the server speaks an older protocol version. In Model Context Protocol (MCP) version 2026-07-28, `resultType` is the field of a `Result` that indicates what type of result it is, so the client can determine how to parse the result object. Servers implementing 2026-07-28 MUST include it.

Servers on earlier protocol versions don't send the field at all, and the protocol has a backward compatibility rule for them: when a client receives a result from such a server, it MUST treat the absent `resultType` as `"complete"`. Your client should therefore parse that older server's result as a finished one holding the final content, and not reject it. If you also maintain a server on 2026-07-28, it has to set `resultType` on its results.